Technical writer Ingrid copied an identifier from a chat thread so she could nudge a documentation cleanup running remotely. Her terminal replies with `Session not found:` followed by the value she pasted.

With `claude --cloud <session-id>`, the Claude Code error `Session not found: <id>` means the ID or URL given doesn't match a cloud session that she can access. The check is to compare it against the session's claude.ai/code URL, the address shown for that session in Claude Code on the web. Ingrid opens the session in her browser, notices that her pasted value lost its last few characters, and sends again with the complete ID:

```bash
claude -p "your message" --cloud <session-id>
```